**Which requests does the project-level CMEK key apply to for Claude on Google Cloud's Agent Platform?**

In the Claude API's beta Data Controls API for Google-managed projects, the customer-managed encryption key (CMEK) control is the key in your Google Cloud KMS that is set for each region. It covers two groups of the project's requests: those that name no user profile, and those that name a user profile with no key of its own for the project. The control's type is `BetaGoogleManagedProjectCMEKControl`, which takes one of two forms, `BetaGoogleManagedProjectCMEKDisabled` or `BetaGoogleManagedProjectCMEKEnabled`. Because keys are set per region, check each region you care about instead of assuming a single project-wide key.